**I've built plenty of Brevo automations, and the tricky parts are always re-entry and exit rules. Am I right that the Brevo Skills – Automations.app plugin covers those when planning a workflow?**

You're right. The brevo-automation-workflows skill in Brevo Skills – Automations.app plans Brevo automations, and the plugin's Claude marketplace listing names both re-entry and exit rules among the things it handles. The full list is verified triggers, delays, splits, re-entry, exit rules and a suitable messaging channel. A plan therefore addresses what starts the automation, where it waits, where it branches, whether contacts can enter again, when they leave and which channel carries the message.